The Compliance API's Security posture endpoint (`GET /v1/compliance/organizations/{organization_id}/security_posture`) can return a different result after Anthropic changes a recommended value. In that case the cause lies with Anthropic, not with the organization: no administrator has to edit anything. Since every control is evaluated when the endpoint is called, two calls on either side of such an update might disagree about a control whose setting has stayed put.